**Why "a tenth of the input price" gave the wrong quote**

An agency builds voice-of-the-brand chatbots and quotes running costs to clients. Its spreadsheet prices reused prompt content at one tenth of the input rate for every model, and a quote for Claude Sonnet 5.6 came out too high.

A prompt cache read, meaning input served from the cache, has no single price ratio. As a share of base input price it is:

- 10% on models such as Claude Sonnet 5
- 5% on Claude Opus 5.6, Opus 5.5, Sonnet 5.6, and Sonnet 5.5
- 2.5% on Claude Fable 5.2, Mythos 5.2, Fable 5.1, and Mythos 5.1

Claude Sonnet 5 and Claude Sonnet 5.6 both list input at $2 per million tokens, yet their reads cost $0.20 and $0.10. Claude Fable 5.2, at $8 input, also lands on $0.20. The spreadsheet needs one percentage per model.